After launching his last service, Kwame discovered that he had no quick way to see whether it was running, the admin page loaded every customer at once, and test and live settings were tangled together. He wants those extras included from day one this time.

Anthropic's guide "Scaling agentic coding across your organization" contains a sample prompt asking Claude Code for a user-management REST API, with a short list of additional features:

- environment-based configuration for development, staging and production
- request/response logging middleware
- a health check endpoint, `GET /api/health`
- API versioning support, as in `/api/v1/...`
- pagination (results delivered a page at a time) for user listing endpoints
- basic search for admin user management

The health check, pagination and per-environment configuration each match one of Kwame's three regrets. Listing them beside the core endpoints makes them part of the original request.